`"between_tools"` is the `thinking.type` value that Claude Sonnet 5.5 takes on the Messages API to turn off up-front thinking, the reasoning that would otherwise come before an answer. The model accepts it only at `high` effort or lower. Progress updates still arrive as thinking blocks, and a request with no tools returns only text. In the Anthropic Python SDK:

```python
import anthropic

client = anthropic.Anthropic()

response = client.messages.create(
    model="claude-sonnet-5-5",
    max_tokens=1024,
    thinking={"type": "between_tools"},
    messages=[{"role": "user", "content": "Label this ticket billing or bug: I was charged twice."}],
)
```